**Finding which tool the assistant called and who provides it**

To see what the assistant invoked in a chat, a Claude Compliance API client reads the tool's `name` and its arguments in `input`, which is a JSON-encoded string rather than an object. The provider shows up, where one applies, in `integration_name` and in `mcp_server_url`; the latter contains only the MCP server's scheme, host and path. An `id` like `toolu_01AbC...` identifies the call. In Get chat messages responses, these fields make up the block of type `tool_use`.